**I never turned on approvals for my MCP tools, so a scheduled run can't get stuck waiting on one, right?**

It can. In Claude Managed Agents (beta, `managed-agents-2026-04-01`), MCP tools default to `always_ask`, which pauses their calls for approval even though you configured nothing. Calls under `auto` pause too when no determination is reached.

A scheduled deployment fires its sessions with no client attached, so either kind of paused call holds the run until something answers it, and the wait is indefinite. Answer those calls from a `session.status_idled` webhook handler. For sessions with async tools, that webhook might not fire for such a call, so also list the events of `running` sessions.